The most recent time buckets in the legacy Claude Enterprise usage report can be incomplete, because the underlying data typically refreshes every 4 hours. A caller who wants stable numbers should end the range at or before the latest refresh. In the Claude API's `GET /v1/organizations/analytics/usage_report`, called with a `read:analytics` key, that means choosing an `ending_at` no later than the timestamp the response gives in `data_refreshed_at`; buckets past that point are only partly filled.